To read the connection token that an MCP tunnel currently uses, the Claude Admin API offers a `POST` request to `/v1/organizations/tunnels/{tunnel_id}/reveal_token`, where `{tunnel_id}` identifies the tunnel. Code that depends on this route has a limited life, because the route is marked deprecated, has been superseded by `/v1/tunnels` on the Claude API, and is due for removal after a migration window. The operation's name is Reveal Tunnel Token.